A crashed session can often be revived from a phone or browser without touching the machine: sending it a message is enough for Claude Code to serve it again. That behavior belongs to Remote Control server mode, the process launched by `claude remote-control`, on Claude Code v2.1.238 and newer. Three startup flags change the outcome. With `--spawn=session`, `--continue`, or `--session-id`, a crash makes the whole server exit, and a restart of the server is the way back.